# The Execution Model of a Claude Code Dynamic Workflow

A dynamic workflow in Claude Code is a JavaScript script, written by Claude, that orchestrates many subagents (worker agents that each take one task). Workflows are available on all paid plans, with Anthropic API access, and on Amazon Bedrock, Google Cloud's Agent Platform, and Microsoft Foundry. Pro users enable them from the Dynamic workflows row in `/config`.

The workflow runtime executes the script in an isolated environment, apart from your conversation. What each agent returns is held in script variables, so intermediate results do not land in Claude's context. The runtime also records every agent's result as the run advances, and that record is what makes a run resumable within the same session.

The script is a coordinator and has no direct access to the filesystem or the shell. Reading files, writing files, and running commands are jobs for the agents. Module loading is also unavailable: a script containing `import()` fails before the run starts. When a step needs a library, it belongs in an agent's task.

A run does not accept user input partway through. Only two things make it pause on its own: an agent's permission prompt and a usage-limit wait. If you want to approve one stage before the next begins, run each stage as a separate workflow.

The orchestration remains open to inspection. Claude Code writes the run's script to a file under your session's directory in `~/.claude/projects/`, except when Claude starts the run from a script file's path. Claude is given the path at the start of the run, so asking for it is enough. With that file you can read the plan Claude wrote, diff it against an earlier run's script, or change it and have Claude relaunch from your version.